**Q: We host our own GitHub Enterprise Server. I figured I'd use the remote GitHub connector in Claude Desktop and aim it at our instance. That works, right?**

It doesn't. In Claude Desktop on third-party inference, the remote GitHub connector, whose server GitHub hosts, works with github.com only. For GitHub Enterprise Server you need the local connector, which runs the github-mcp-server bundled in the app. Set `host` in its `managedMcpServers` entry to your instance's base URL.

The local connector also gives you more ways to limit the tools that Claude gets. The remote connector has only per-tool `toolPolicy` (approval locks on individual tools). The local one has `toolPolicy` too, plus `toolsets` to choose which tool groups are enabled and `readOnly` to leave out the write tools.